Cooks have messy hands, so Mateo wants people to talk to his recipe app and hear it answer aloud. In his prototype the pause between question and spoken reply is long enough that testers repeat themselves.

The Claude Cookbook has a recipe for this kind of product: "Low latency voice assistant with ElevenLabs", published in November 2025. It builds a low-latency voice assistant by combining Claude with ElevenLabs. ElevenLabs handles both audio directions, which are speech-to-text for turning the spoken question into text and text-to-speech for turning the reply into audio. Low latency, meaning a short delay, is the stated aim of the build, and delay is the fault in Mateo's prototype. He can find the recipe in the Integrations category at platform.claude.com/cookbook.